Priya is building a tutoring bot for a language school. On the third exchange with a test student, the bot asks for the student's name again, as though the first two messages never happened. Her code sends Claude only the newest message each time.

The cause is that Anthropic's Messages API is stateless. Claude cannot see the conversation history of prior turns. Carrying that history forward is the job of the agent harness, the software scaffolding around the model that includes the loop, tools, context management and guardrails. At each turn, Priya's harness has to package the new context together with all past actions, the tool descriptions and the instructions, and send the whole bundle to Claude. For her bot, that means the student's latest message travels with the earlier exchanges and the tutoring instructions on every request.